**Two questions that `ant auth status` answers**

Many puzzling results from `ant`, the command-line client for the Claude API, come down to one of two questions: which credential was sent, and which workspace it can see. The command `ant auth status` reports both.

*Which credential won?* The CLI can find credentials in several places, and a login profile (the settings and tokens stored by `ant auth login`) is not first in line. An exported `ANTHROPIC_API_KEY` or `ANTHROPIC_AUTH_TOKEN` takes priority. Before `ant` 2.17.0 such a variable overrides every profile. From 2.17.0 there is a single exception, a profile passed with the `--profile` flag. A variable left over from older work is the number one auth trap for this reason. The CLI does announce the override, in a note written to stderr, which is easy to lose when a script redirects that stream. The status command names the winning source directly.

*Which workspace is active?* A token from an interactive login is tied to one organization and to at most one workspace within it, and the API returns only resources that belong to that workspace. Suppose a developer creates an agent on Monday, logs in again on Wednesday and picks a different workspace in the browser. The agent is now absent from list results. The usual explanation for a missing agent, session or file is exactly this mismatch between the workspace that created the resource and the workspace of the current token, and the active workspace shown in the status output confirms it.

```sh
ant auth status
```

The command reports status only, so its exit code should not serve as a health check in a script.